Hitting a plan limit produces no limit-reached error for a paid Claude user who has enabled usage credits in Usage settings, because requests carry on at pay-as-you-go pricing. Claude announces the changeover along with the reset time. The wording is either "5-hour limit resets [time] - continuing with usage credits" or "Now using credits. Your plan limit resets [day] at [time]", shown instead of errors such as "5-hour limit reached - resets [time]".